JetBrains' Claude Agent is built on Anthropic's Claude Agent SDK, and through it uses the foundational building blocks that make Claude Code effective. There are four of them in Anthropic's case study: context management, file operations, tool calls and code execution. With Claude Agent, all four are native within JetBrains IDEs.